Rows refuse to leave the "waiting" list in a wind-tunnel lab's admin app. The app grants more Claude budget by writing the new cap, engineers get their higher cap, and yet each ask still shows as open.

The app calls the wrong one of two similar endpoints in the Spend Limits API for Claude Enterprise organizations. `POST /v1/organizations/spend_limits` sets a per-user spend limit, but it does not transition that member's `pending` spend limit increase request. The call that answers a request is:

```text
POST /v1/organizations/spend_limit_increase_requests/{id}/approve
```

Approving writes the same per-user spend limit row that the direct call writes, and it also resolves the request. The lab's app should use the approve endpoint whenever it is responding to a member's request, and keep the direct call for changes nobody asked for. Both need an Enterprise Admin API key with the `write:spend_limits` scope.